A chat backend shortens its first few messages to save space, then sends the history to Claude Sonnet 5.6 with the model's previous thinking blocks still included. That Messages API call can fail with a 400 error. The shortened messages sit before the returned thinking blocks, and on Claude Sonnet 5.6 nothing in that position may change. This is the earlier-turns requirement: whenever thinking blocks go back in a multi-turn request, the content that precedes them stays unchanged.